**Reviewing an inherited system prompt for silencing rules**

Before writing a new instruction that asks Claude Fable 5.1 to report progress, read through the system prompt that is already there. Prompts carried over from earlier models may include rules meant to rein in frequent commentary during a task. Removal comes first, and an added request for updates follows only if more are still wanted. A typical rule to look for and delete reads like this:

```text
hold all findings for the final response
```